**Who is Pratham's Second Chance program for, and what was holding it back?**

Second Chance is a program of the education nonprofit Pratham for young women who dropped out of school. It helps them prepare for India's 10th-grade board exam, a credential that many jobs require. The women it serves do not have access to trained subject-matter instructors.

The constraint was grading. Nishant Baghel, Pratham's Director of Technology Innovations and a visiting scientist at MIT Media Lab, described it this way: "These women didn't get a chance to practice the exam enough times because we didn't have enough people to grade all those answers." The Claude case study on Pratham likewise places the bottleneck in grading capacity, not in curriculum or motivation.